**If something patched `httpx` and broke, I'd see an error, wouldn't I?**

*We moved the `anthropic` Python SDK from 0.x to 1.x. No exceptions from Sentry or our `vcr` setup, so I assume both are fine.*

The absence of errors proves nothing here, because this failure is silent. Version 1.x sends its requests through `httpx2`, the maintained fork of `httpx`, so a tool that patches `httpx` simply stops seeing SDK traffic. Two families of tools are affected:

- **HTTP mocking:** `respx`, `pytest_httpx` / `httpx_mock`, `vcr` and `MockTransport`.
- **Tracing and APM (application performance monitoring):** OpenTelemetry's `HTTPXClientInstrumentor` from `opentelemetry.instrumentation.httpx`, and Sentry's `HttpxIntegration`.

Search your project for each of those names and review every hit, including your `vcr` usage and any `HttpxIntegration` setup.